**Q: Team plan. Where's the Claude Code usage dashboard, and who can open it?**

Go to claude.ai/analytics/claude-code. That address serves both Claude for Teams and Claude for Enterprise plans, and the roles that can view it are Admins and Owners. Once inside, you'll find usage metrics, contribution metrics through a GitHub integration, a leaderboard and data export. The contribution part is in public beta and has to be enabled separately. Don't confuse this page with platform.claude.com/claude-code, which is the Claude Code dashboard for API customers who work through the Claude Console.